**Q: Okay, so my Zoom token is valid. What else should my server check before and during the actual request?**

Three steps remain after the token validity check in the authorization validation flow of the Zoom plugin for Claude's Authorization Patterns reference.

Step 2 validates required scopes, the named OAuth permissions on the token. When the token lacks the scopes for the operation, your backend returns a 403 response that lists the required scopes.

Step 3 checks resource permissions. It asks whether the user has access to this resource and whether the user is an admin, owner or member.

Step 4 executes the operation. Your backend calls the Zoom API and handles any API-level authorization errors, so error handling is still part of the flow after the earlier checks pass.